**`{workspace}`: `default` or a workspace ID**

`{workspace}` in a Claude Managed Agents Console trace URL takes one of two kinds of value. `default` is correct only when the API key belongs to the organization's Default workspace; every other workspace requires its workspace ID. The session response has no workspace field, so the ID is read from the Console URL bar or kept as a config value beside the API key. In TypeScript, with `workspace` holding that value:

```ts
console.log(`https://platform.claude.com/workspaces/${workspace}/agents/sessions/${session.id}`);
```